An IT administrator, Folasade, gets a ticket: a developer launched `claude --safe-mode`, the Claude Code flag that disables customizations, and a company hook still ran. The developer thinks the flag is broken.

It's working as designed. Where an organization manages Claude Code, safe mode leaves part of the managed configuration running:

- the policy in managed settings
- status line and file-suggestion commands set in managed settings
- command, HTTP, prompt, and agent hooks set in managed settings

On v2.1.326 or later, two more things stay on: command, HTTP, prompt, and agent hooks in force-enabled plugins, and the organization's mods.

Folasade replies that behavior coming from these items can continue in safe mode. She asks the developer to run `/status`, which shows the active settings sources and whether managed settings are in effect.